`targets()` is the beta sub-resource for Claude Tag bundle targets in the Anthropic Rust SDK, reached as `client.beta().organization().claude_tag().bundles().targets()`. It offers four methods: `create`, `retrieve`, `list` and `delete`. It has no `update` method. This sets it apart from the sibling sub-resources `credentials()` and `domains()`, each of which has all five methods, `update` included.

```rust
let targets = client.beta().organization().claude_tag().bundles().targets();
// methods: create, retrieve, list, delete
```